**Hardware Buddy window isn't listing my claude-desktop-buddy stick. Fixes?**

The README for anthropics/claude-desktop-buddy gives two things to check when discovery in the Claude desktop app doesn't find the stick.

First, make sure the stick is awake. Any button press wakes it. The screen powers off by itself after 30 seconds of no interaction, unless an approval prompt is up.

Second, open the settings menu on the stick and check that bluetooth is on. Holding button A, the one on the front, opens the device's menu.

The Hardware Buddy window itself is opened with Developer → Open Hardware Buddy…, and it needs developer mode enabled.